Volunteers at a tenant advice hotline read Claude-generated summaries of local housing statutes while callers wait. They keep asking the developer the same thing: where in the statute does it say that? For now they open the full text in another tab and hunt for the passage by hand.

The Citations recipe in the Claude Cookbook is the resource for this need. It gives guidance on ensuring the accuracy and explainability of information, and it is at https://platform.claude.com/cookbook/misc-using-citations.

Citations matter in legal summaries because proper attribution supports credibility. Claude can be prompted to include accurate citations for all referenced legal points, which makes the summarized information easier to review and verify. The developer can work through the recipe, then revise the summarization prompt so that it asks for a citation for each legal point.